An escape-room company's hint agent starts a new session for every group of players. After a busy summer, the developer finds thousands of old sessions still there. He wants to keep the record of which puzzles needed hints and has no use for the rest.

This is how Claude Managed Agents (beta) works: sessions are stateful resources, and their transcripts persist until you delete them. Managed Agents is not eligible for zero data retention (ZDR), with one exception, which is self-hosted Managed Agents under Legacy ZDR.

Anthropic's recommendation has two steps, and the order matters for his goal. First he stores the events he wants to keep in his own logs, here the hint requests. Then he deletes the sessions he no longer needs.